HTTP 404 with the error type `not_found_error`, when it refers to a model on Claude Models on Google Cloud (Anthropic managed), is a statement about access: the organization can't use that model. The remedy is to choose another model. Model IDs on this platform are the Claude API's, such as `claude-opus-5-6` and `claude-sonnet-5-6`, with no prefix and no `@` date separator. The error differs from a 403, which can point to a disabled Google service or a missing IAM role.